**Worked example: retrying a Claude Opus 5.5 refusal on Claude Opus 4.8**

A request to Claude Opus 5.5 reads 100,000 tokens from that model's prompt cache and is then refused. It was sent with the beta header `fallback-credit-2026-07-01`, which enables fallback credit, so the refusal includes a credit token. The developer retries on Claude Opus 4.8, and in this example that model counts the prompt at the same number of tokens. Prices are in USD.

| How the retry is sent | Rate applied to the 100,000 tokens | Cost |
| --- | --- | --- |
| Without the credit token | 5-minute cache write, $6.25 per million | $0.625 |
| With the credit token | Cache read, $0.50 per million | $0.05 |

The arithmetic is direct: 100,000 tokens is a tenth of a million, so each cost is a tenth of the listed rate, and the difference is $0.575. Both rates belong to Claude Opus 4.8, the fallback model. A different fallback model has its own cache read price.

Three rules shape the result. First, the credited amount is measured with the fallback model's token count of the prompt, which is why the example assumes equal counts. Second, the amount is capped at what the refused request read from its cache, so no more than 100,000 tokens could be credited here. Third, the credit values the cache at the 5-minute write price.

Timing decides which row applies. The token lasts 5 minutes, and a retry that comes after it expires pays the write price, the $0.625 row. Neither row includes the refusal itself or any server tools that ran ahead of it, since fallback credit refunds neither.